"Introduction to Claude Cowork" is a Claude Academy course that takes 2.5 hours and includes 1 quiz. It has four parts: Meet Claude Cowork (4 lessons), Make Claude Cowork yours (4 lessons), Use Claude wherever you work (2 lessons), and Sharing and safety in Claude Cowork (4 lessons). It requires a paid Claude plan: Pro, Max, Team, or Enterprise.